**Added the Sentry server. Where's the login step in Claude Code?**

It's inside a session, in the MCP panel, which manages your Model Context Protocol servers. For a server that uses OAuth browser sign-in, such as Sentry:

1. Start a Claude Code session.
2. Open the panel:

```text
/mcp
```

3. Select `sentry` (or whatever name you gave the server) and press Enter.
4. Choose `Authenticate`. Your browser opens Sentry's sign-in page.
5. Approve the connection on that page.

When you return to Claude Code, the server's status has changed to connected. Other OAuth-protected services, such as Linear and Notion, follow the same steps under their own server names.